A site owner looking into how a website appears in ChatGPT, Perplexity, Claude and Gemini may want a score, a view of what has changed, a comparison with rival sites and fixes to apply. One Claude marketplace listing names all four as outputs: an AI-visibility score, what changed over time, competitor comparisons, and specific fixes. They come from the Website Auditor plugin.